No errors appear in the logs of a farm-equipment diagnostics agent, so its developer concludes that every prompt is stored for reuse right to its end. A clean log does not prove that.

The agent uses automatic caching on the Claude Messages API: a top-level `cache_control` field that lets the system place the cache breakpoint, the end of the stored prefix. If the request's last block is not eligible as a breakpoint target, the system silently walks backward to the nearest eligible block and uses that one. If no eligible block exists, caching is skipped for the request. Neither case gives a warning.

In Python, the developer can inspect the token usage of a response:

```python
print(response.usage.model_dump_json())
```

This behavior concerns every platform except Amazon Bedrock (`bedrock-runtime`), where the top-level field itself causes a 400 error.